**Q: I remember Remote Control in Claude Code having no subcommand that regular users could run. Is that still how it is?**

That memory is out of date. Claude Code 2.1.51 (February 24, 2026) added this subcommand for external builds:

```
claude remote-control
```

The release notes described it as enabling local environment serving for all users. A day later, version 2.1.58 (February 25, 2026) expanded Remote Control to more users.

So there were two steps in late February 2026: the `claude remote-control` subcommand reached external builds in 2.1.51, and the feature's availability widened in 2.1.58. If the subcommand is missing on your machine, `claude --version` shows whether your installation predates 2.1.51.